**My MCP App is listed in Claude but fails to open from its tile**

*The tile shows on the Artifacts page, so the entry point mark must be fine. Clicking it fails, though. The tool is named `studio__open`.*

The tool's `name` is a likely cause. For a tool marked as a global entry point, avoid these three patterns in `name`:

- two underscores in a row
- two dots in a row
- a dot next to an underscore

With any of them, Claude still lists the app, but opening it from the entry point can fail. `studio__open` has consecutive underscores, so rename it to something like `open_studio`, then refresh the connector's tools list to see the change immediately.